**Q: Where do I download the Splunk add-on for Claude for Government audit logs? A colleague was sure there is one.**

No separate Splunk add-on exists for the Claude for Government Compliance API. The reference implementation for a Splunk HTTP Event Collector job is a scheduled polling worker. It requests events with `since` set to a saved timestamp called the watermark, forwards each one to Splunk, and follows `after_id=<last_id>` until `has_more` is false. It then moves the watermark to one hour before the newest `created_at` it saw, since events can arrive out of order, and deduplicates on event `id`. Keep the job running, because a gap longer than 30 days can't be recovered.